**A teammate told me to try "ultracode" in Claude Code. What does it do, and is there a catch?**

Ultracode is a setting that makes Claude plan a dynamic workflow for every substantive task in the session. You switch it on with this command:

```
/effort ultracode
```

The catch is token consumption: for as long as ultracode is on, your requests use more tokens. Weigh that before enabling it, because the setting covers each substantive task in the session and not only the next one you ask for.